**Get Federation Rule (Claude API)**

Get Federation Rule is the Claude API endpoint at `GET /v1/organizations/federation_rules/{federation_rule_id}`. It retrieves one workload identity federation rule, selected by the ID placed in the URL path, and responds with a `FederationRule` object. A federation rule is an authorization rule that binds an external OIDC identity to Anthropic. Callers authenticate with an OAuth access token that has the `org:admin` scope, because this endpoint does not accept Admin API keys.